**Incident write-up: a plant-diagnosis chat that slowed with every photo**

*Symptom.* A gardening assistant built on the Claude API with `claude-opus-5-6` and the Anthropic Python SDK answered the first leaf photo quickly. Request size and latency then rose as users added more photos to the same conversation.

*Cause.* Every photo was sent to Claude's vision feature as a base64 source, meaning that the image was encoded as text and carried in the request body. That source has three keys:

```python
{"type": "base64", "media_type": "image/png", "data": leaf_data}
```

Here `leaf_data` holds the whole encoded picture. A multi-turn conversation or agentic workflow resends its complete history with each request, so the bytes of the first photo traveled again on every later turn, along with those of every photo added since.

*Fix.* Each photo now goes to the Files API a single time, and the history keeps only its `file_id`:

```python
import anthropic

client = anthropic.Anthropic()

with open("leaf.jpg", "rb") as f:
    uploaded = client.files.upload(file=("leaf.jpg", f, "image/jpeg"))

message = client.messages.create(
    model="claude-opus-5-6",
    max_tokens=1024,
    messages=[{
        "role": "user",
        "content": [
            {"type": "image", "source": {"type": "file", "file_id": uploaded.id}},
            {"type": "text", "text": "What is wrong with this leaf?"},
        ],
    }],
)
```

The file is opened in binary mode, the upload result's `.id` fills `file_id`, and the source type is the string `"file"`. Payloads stay small however many photos pile up, and the base64 encoding overhead is avoided.

*Limit of the fix.* Amazon Bedrock and Claude Models on Google Cloud (Google managed) accept only base64 image sources. A deployment on either one cannot use `file_id` references.